**The "Policy files in this change" section**

**Policy files in this change** is a section of the comment that Claude leaves on a pull request under Claude Approvals. It tells you when a new custom classifier is ready to merge. Put the classifier's `def.yml` and the `.claude/approvals.yml` edit that names it in a single pull request, and merge once this section reports no refusal. If the rule you edited is enforced, expect the warning "rules still hold on these files", which doesn't block the merge. Claude Approvals is in public beta on Team and Enterprise plans.